**Tuning pruning and summarization to the workload**

Workload shape decides how screenshot pruning and server-side summarization should be set. If runs are consistently short, pruning can be disabled so that summarization acts only as a rare safety net:

```
image_prune_strategy="none"
```

Consistently long, visual runs call for a smaller `image_prune_interval`, with summarization retained for text, which pruning cannot remove. Without changes, image-heavy runs prune before the summarization trigger and light runs neither prune nor summarize. That balance comes from `image_prune_min=3`, `image_prune_interval=40` and `autocompaction_trigger_tokens=150_000`, the defaults of Anthropic's computer-use-best-practices quickstart, whose README gives this advice.